An online furniture shop creates a Claude client in many places across its PHP codebase: product descriptions, review summaries, a returns assistant. The developer wants all of them traced and would rather not edit each constructor to pass tracing objects.

Global registration of an OpenTelemetry tracer provider suits this. The tracer provider is the object that handles spans, the records of traced operations. It is registered once through the builder on `OpenTelemetry\SDK\Sdk`, together with a propagator that carries trace context, and the Anthropic PHP SDK client is then created with no tracing arguments:

```php
use Anthropic\Client;
use OpenTelemetry\API\Trace\Propagation\TraceContextPropagator;
use OpenTelemetry\SDK\Sdk;

Sdk::builder()
    ->setTracerProvider($tracerProvider)
    ->setPropagator(TraceContextPropagator::getInstance())
    ->buildAndRegisterGlobal();

$client = new Client();
```

The closing call, `buildAndRegisterGlobal()`, performs the registration. It belongs in startup code, because the provider must be registered before the first Claude API call that should be traced.